Two comparisons can appear in a rebalance review, and only one of them writes anything. The allocation Before / After needs no save at all. Comparing today's book against the proposed one on the analytics platform does, because the proposed book becomes its own saved portfolio; that step runs only at the advisor's request, and saying yes to the offer is the agreement. The distinction is made by the portfolio-rebalance-review skill in Claude for Financial Advisors from Anthropic.